**Was the plugin reload applied? (TypeScript Agent SDK)**

After requesting a cache-aware reload with `holdOnCacheImpact` (Agent SDK v0.3.268 or later), TypeScript code learns the outcome from `held`. An unapplied reload gives `true`, and the returned collections show the unchanged session. A reload that went ahead because no prompt cache impact was found gives `false`. The field is missing if you omitted the option, or if a Claude Code executable before v2.1.268 applied the reload. To force a held reload, repeat the call with no option:

```typescript
// q is the Query object that query() returned
const result = await q.reloadPlugins({ holdOnCacheImpact: true });
if (result.held === true) await q.reloadPlugins();
```